Silence is all a shipyard developer gets after running the final command of a credential swap for a parts-lookup assistant. Is that success or failure?

It's neither yet. On a Docker Compose install of a Claude Enterprise MCP tunnel, this command removes the old tunnel client only if the second one has authenticated with the new connect token. `OLD` and `NEW` hold the two container IDs, set earlier in the same shell.

```bash
sleep 5; docker logs "${NEW:?}" 2>&1 | grep "at capacity" ||
  { docker logs "$NEW" 2>&1 | grep "relay authenticated" && docker stop "$OLD" && docker rm "$OLD"; }
```

Read the output this way:

- `relay authenticated`: the new client has authenticated, so continue.
- Nothing: run the command once more.
- Nothing a second time, or `at capacity`: remove the second tunnel client. Read the cause with `docker logs "$NEW"`, then run `docker rm -f "$NEW"`.